HTTP 408, 409, 429 and any status of 500 or above are the responses that the Anthropic Python SDK retries on its own, together with connection errors. The retries use exponential backoff, meaning that the wait grows from one attempt to the next. A Claude API client created as `anthropic.Anthropic()` makes 2 retries by default, without any retry code from the developer.